**Q: How much more code is Anthropic shipping, and did review rules loosen to allow it?**

Sachin Malhotra, an engineer on Anthropic's Continuous Integration team, wrote on August 18, 2026 that the company's software engineers were on average shipping 8x as much code per quarter as they did from 2021 to 2025. By his account, the quality bar stayed high. He listed three rules: every PR has a named human owner, every change requires approval to merge, and every change goes through the same set of CI gates.